**Where did an old attestation comment go? A teammate swears she wrote one**

*We can't add comments on the Security posture page in claude.ai anymore, and her earlier one isn't visible either. Was it erased?*

It may simply be hidden. Some organizations cannot save attestation comments because of their data-handling settings. A comment saved before those settings applied remains stored with its attestation, but the page hides it.

No one in your organization can read such a comment. It isn't shown on the page, in the report you download from the page, or through the Compliance API.

It can still be lost, though. Clearing the attestation deletes it irreversibly, and in some cases saving the attestation again deletes it without showing it first. If a save is refused over this comment, contact your Anthropic account team.